# How to fetch one federation rule from the Claude API

A workload identity federation rule in an Anthropic organization can be read individually with the Claude API's Get Federation Rule endpoint, `GET /v1/organizations/federation_rules/{federation_rule_id}`. A successful call returns a `FederationRule` object for the rule that was named.

**Step 1: Get the right credential.** The endpoint requires an OAuth access token that carries the `org:admin` scope, and it does not accept Admin API keys. There are two ways to obtain such a token. One is to log in from the command line:

```bash
ant auth login --scope org:admin
```

The other is to use a token that comes from a workload identity federation rule.

**Step 2: Find the rule's ID.** The endpoint has exactly one path parameter, `federation_rule_id`, which is a string. Federation rule IDs begin with `fdrl_`, as in `fdrl_01SDCCSbTxrXDpWc1phhtcfK`. Store the ID in a shell variable:

```bash
FEDERATION_RULE_ID=fdrl_01SDCCSbTxrXDpWc1phhtcfK
```

**Step 3: Send the request with curl.**

```bash
curl https://api.anthropic.com/v1/organizations/federation_rules/$FEDERATION_RULE_ID \
    -H 'anthropic-version: 2026-10-21' \
    -H "Authorization: Bearer $ANTHROPIC_API_KEY"
```

The variable name `ANTHROPIC_API_KEY` can mislead here. The value sent after `Bearer` has to be the `org:admin` OAuth access token from step 1, not an Admin API key.

**Step 4: Confirm the result.** A 200 response carries the rule as JSON, with its `fdrl_` identifier in the `id` field.